A mobile trivia game uses Claude in two places: a hint generator documented as "Haiku 4.5" and an answer checker documented as "Haiku 3.5, originally Haiku 3." The developer is rebuilding the config file and needs to know which names still have a usable ID.

Claude Haiku 4.5 is the previous-generation Haiku, still served on the Claude API as `claude-haiku-4-5`. Claude Haiku 3.5 was retired on February 19, 2026 and Claude Haiku 3 on April 20, 2026, so rolling back is not an option; the suggested replacement for both is Claude Haiku 5.5, `claude-haiku-5-5`. Those dates hold for the Claude API, Claude Platform on AWS, Claude Models on Google Cloud (Anthropic managed) and Microsoft Foundry, while Amazon Bedrock and Claude Models on Google Cloud (Google managed) set their own schedules. The Python config:

```python
HINT_MODEL = "claude-haiku-4-5"
CHECKER_MODEL = "claude-haiku-5-5"
```